**The manual spot-check for an LLM judge**

A spot-check, in a `/claude-api hillclimb` run, means reading a handful of the app's outputs by hand. It is called for when the eval's grader is a model-as-judge (a language model that scores outputs) and the score leaps further than the round's change could plausibly explain. The outputs are shown to the user, and the aim is to confirm that the judge is not rewarding a surface pattern the change happened to introduce. Until that is done, the jump counts as suspicious before it counts as good news.